**`server_tool_results.except.tools`**

In the Anthropic Terraform provider's `anthropic_beta_agents` data source, `except.tools` is a read-only list inside the web_fetch tool's `server_tool_results` block, which governs whether web_search and web_fetch results contribute URLs that may be fetched. The list names the tools whose results do not contribute. It holds between 1 and 128 entries, and every entry has a different name. An empty list is rejected; "all" is the way to leave out no tool's results.

```
items.tools.agent_toolset_20260401.configs.web_fetch.url_sources.server_tool_results.except.tools
```